The `start` skill in Anthropic's productivity plugin opens with an inventory. Its first instruction has Claude look in the working directory for four items:

- `TASKS.md`, the task list
- `CLAUDE.md`, the working memory
- `memory/`, the deep memory directory
- `dashboard.html`, the visual UI

What Claude finds in this check determines which pieces the skill creates next and whether the first-run memory bootstrap is needed.